**`client.files.retrieve_metadata`**

`client.files.retrieve_metadata(file_id=file_id)` is a Files API method in the Anthropic Python SDK that returns information about a file identified by its `file_id`. The result includes `filename` and `size_bytes`, the file's size in bytes. It can be used on files that Agent Skills create through the Claude Messages API.

```python
client = anthropic.Anthropic()
file_id = "file_011CNha8iCJcU1wXNR6q4V8w"
file_info = client.files.retrieve_metadata(file_id=file_id)
print(f"Filename: {file_info.filename}, Size: {file_info.size_bytes} bytes")
```